**Cancelled requests show up as API errors (Anthropic TypeScript SDK)**

*Our chat UI has a stop button. Whenever someone clicks it, our handler for `APIError` fires and we count a failure, even though the network and the Claude API were both fine. What is being thrown?*

You are catching `APIUserAbortError`. The SDK (`@anthropic-ai/sdk`) throws it when your own code cancels the work, which happens in two ways: you abort a request through the `signal` request option, which takes an `AbortSignal`, or you call `abort()` on a stream from `client.messages.stream()`.

This error doesn't come from a failed connection or from an error response, yet a check for `APIError` still matches it. To keep cancellations out of your failure count, test for `APIUserAbortError` before the general `APIError` check.